**Silent invalidators that a payload diff exposes**

A payload diff compares the full JSON bodies of consecutive Claude API requests, and its value lies in inspecting what was sent instead of what the code appears to send. Prompt caching depends on exact bytes, so three kinds of bug can break it while passing code review: serialization that is not deterministic, a library that reorders keys or fields, and a value that stays constant within one request but changes between requests. Each appears as a divergence in the region that the two payloads should share.